**package.json template: name, module type and Node version**

The package.json template in the mcp-builder skill's Node/TypeScript MCP guide (Anthropic's anthropics/skills repository) sets the basic identity of a server package. Its name follows the pattern `{service}-mcp-server`, where `{service}` stands for the service being integrated. It also sets the module type, the main file and the minimum Node version:

```json
{
  "name": "{service}-mcp-server",
  "type": "module",
  "main": "dist/index.js",
  "engines": {
    "node": ">=18"
  }
}
```

That excerpt omits the template's other fields. The guide covers v1 of `@modelcontextprotocol/sdk` and is only for projects that already depend on v1.